Medical necessity in a prior authorization review is assessed against the criteria of a coverage policy, so those criteria indicate which clinical data to look for. Claude is accordingly told to concentrate its clinical extraction on what the policy criteria need. Anthropic's Prior Authorization Review skill, a Claude Code skill for health insurance payers in the anthropics/healthcare repository, calls this approach policy-aware extraction in its first subskill, Intake & Assessment.